**Q: With MCP file uploads enabled in Claude Desktop on 3P, does anyone get prompted before a file leaves? Also, how do I stop saves to Google Drive?**

Under `mcpFileUploadsEnabled` (boolean, since 19.28495.0), which covers `http` entries of `managedMcpServers`, recent versions of the app ask before Claude sends its first file to each server. After that first prompt, tool policy and permission mode decide. Local Code sessions also ask about files outside their folders, except in Bypass permissions.

For Google Drive, block `*create_file`, which stops people saving Claude's files there. Keep in mind that a server that does receive an upload can keep the file.